Twenty models can run usage that a product charges to a customer's own Claude organization. The 5.x models are `claude-fable-5-2`, `claude-mythos-5-2`, `claude-fable-5-1`, `claude-mythos-5-1`, `claude-fable-5`, `claude-mythos-5`, `claude-opus-5-6`, `claude-opus-5-5`, `claude-opus-5`, `claude-sonnet-5-6`, `claude-sonnet-5-5`, `claude-sonnet-5`, and `claude-haiku-5-5`. The 4.x models are `claude-opus-4-8`, `claude-opus-4-7`, `claude-opus-4-6`, `claude-opus-4-5-20251101`, `claude-sonnet-4-6`, and `claude-haiku-4-5-20251001`. With `claude-mythos-preview`, they make up the supported list for Linked billing, in beta on the Claude API.